Leaving one storage field blank can spoil the save that enables Enterprise Frontier Safeguards (EFS, beta) on a Claude Platform on AWS workspace. The save might not go through, or it might leave Anthropic Human Review, the review of prompts and responses by an Anthropic team, switched on. EFS needs a bucket in that field even when the Claude Console labels it optional, and when the field is absent you should reach your Anthropic account team before you save. The field is **Safety Case and Transcript storage**.